**Caution on transformative use**

Transformative use, part of the first fair-use factor, had its scope narrowed in 2023, and lower courts are still applying the decision that did it, according to Anthropic's `/ip-legal:infringement-triage` skill in the claude-for-legal repository. That decision is *Andy Warhol Found. for the Visual Arts, Inc. v. Goldsmith*, 598 U.S. 508. Because of it, Claude is instructed to take care when flagging transformativeness in a copyright triage. The other recent touchstone listed alongside it is the 2021 case *Google LLC v. Oracle America, Inc.*, 593 U.S. 1.